**Sorry if this is basic, but our Claude Enterprise MCP tunnel runs on Docker Compose and everyone online mentions `tunnel.domain`. I can't find that anywhere. Where do I fix our domain?**

`tunnel.domain` is the Helm setting. On Docker Compose, the equivalent is `TUNNEL_DOMAIN`, and the ID is `TUNNEL_ID`. Both are edited in the `.env` file on the first host. Ask an Owner to read the values on the correct tunnel's page under **Organization settings > Tunnels** in claude.ai, then change whichever is wrong.

Save the file, but don't deploy the change at this stage. Deployment is the last part of the correction, after any credentials the correct tunnel requires. When you run the correction commands, do so from the install's deployment directory unless a step names a different location.